Zero manual clicks is the goal at a parcel-locker startup, where the infrastructure engineer has put workspaces, service accounts and federation issuers into Terraform. The last item on her list is the rule that lets the pipeline itself obtain admin rights over the Claude organization.

That item stays outside the code. On the Claude API, the Anthropic Terraform provider manages organization resources such as `anthropic_federation_issuer` and `anthropic_federation_rule` with a credential that has the `org:admin` scope: a federation profile whose rule carries it, or a login made with `--scope org:admin`. Holding that scope doesn't cover every change, though. Some changes need the Claude Console even with `org:admin`, and managing a federation rule that grants `org:admin` is one of them.

She manages that rule in the Console and notes the step in her team's runbook. It is one example of the Console-only changes, not the whole list.